**Q: How do I tell people the roadmap changed without it going badly? Does Anthropic's product-management plugin have a structure for that?**

Its roadmap-update skill lays out five steps, in this order:

1. **Acknowledge the change**: be direct about what is changing and why.
2. **Explain the reason**: identify the new information that drove the decision.
3. **Show the tradeoff**: say what was deprioritized to make room, or what is slipping.
4. **Show the new plan**: present the updated roadmap with the changes reflected.
5. **Acknowledge impact**: state who is affected and how.

The sequence opens with the change and its cause, moves to the cost and the revised roadmap, and ends with the people whom the change affects.